**A line in a build log addressed to Claude**

Someone who can influence a build's output adds a line telling Claude to do something other than its task. The application's log-reading tool returns that line along with the rest, and Claude reads it as part of the tool output. An email, a ticket or a web page that a tool fetches could carry it just as well, because the developer controls none of those sources. On the Claude Messages API, this attack is called indirect prompt injection.